Single-keyword alerts have worn out Nadia, a construction project lead: half her vendors write "important" on everything. She wants weak signals ignored, moderate ones mentioned, and strong ones flagged prominently.

The email-agent demo in anthropics/claude-agent-sdk-demos shows this tiering in `smart-urgent-detector.ts`. It is a listener (a TypeScript file exporting `config` and `handler`) with id `smart_urgent_detector` and event `email_received`. Its helper `calculateUrgency` adds points from subject, body, sender and recency into a score capped at 10, and `getUrgencyEmoji` picks a colored marker for that score.

```typescript
const urgencyScore = calculateUrgency(email);
if (urgencyScore < 6) return;

const isHighPriority = urgencyScore >= 8;

await context.notify(
  `${getUrgencyEmoji(urgencyScore)} ${urgencyScore}/10 urgency: ${email.subject}`,
  {
    priority: isHighPriority ? "high" : "normal"
  }
);

if (isHighPriority) {
  await context.starEmail(email.messageId);
}
```

Below 6, nothing happens. A 6 or 7 brings a `"normal"` notification without a star. At 8 or more, Nadia gets a `"high"` notification and the email is starred.